**Q: How do I build the Agent Proxy image with the newest Claude Code, and does anything change for Arm nodes?**

To build the example image for the self-hosted Agent Proxy (public beta) from Claude Code's `latest` channel, run this in the Dockerfile's folder, replacing `<your-registry>` with your image registry:

```bash
docker build --pull --no-cache --platform linux/amd64 \
  --build-arg CLAUDE_CODE_VERSION="$(curl -fsSL https://downloads.claude.ai/claude-code-releases/latest)" \
  -t <your-registry>/agent-proxy:latest .
```

Arm nodes need two edits: use `linux/arm64` in the build command, and use `linux-arm64` in place of `linux-x64` in the Dockerfile's Claude Code download URL.

Next, push the image with `docker push` and copy the `sha256:` digest from the last line of the output. The Kubernetes Deployment manifest references the image by that digest.